**Our traces show hardly any subagent launches on Claude Opus 4.8, even though the orchestrator can hand work off. Did we hit a model limitation?**

You are looking at a default tendency, and a prompt can change it. Claude Opus 4.8 tends to spawn fewer subagents (the helper agents it delegates pieces of work to) when it has no instruction on the matter.

The fix is explicit guidance about when subagents are desirable. Name the situations in your workload where delegation makes sense, for example fanning out across a list of items or reading multiple files, and state them in the prompt. It can also help to name the opposite case: work that Claude Opus 4.8 can complete directly in a single response and should not hand off.